**One conversation, three releases: a timeline**

A coding agent on Claude Opus 5.5, a Claude API model with preserved thinking, runs one conversation through a week of deployments. On such models, a changed `system`, `tools` or earlier message can invalidate later thinking and produce a 400 error from the prefix check.

**Monday.** The conversation starts on release A. The application saves everything it sends and receives, including A's `system` and `tools`.

**Tuesday.** The user reopens it. Resuming is an ordinary next request in which `system`, `tools` and earlier `messages` hold their saved values.

**Wednesday.** Release B rewords the system prompt. For this conversation that is a change to history, so it continues on A. Conversations created from now on use B.

**Thursday.** An engineer finds a second conversation that began on A but whose last successful request used B. It stays on B. Its newest thinking was produced after B, and returning to A would invalidate that thinking.

**Friday.** Release C changes an instruction for safety, so running conversations need it too. It is appended as a system message, which requires a model that accepts them. A tool removed for safety would be appended as a `tool_removal` block in a system message, with the applicable beta header. The agent is in a tool loop, so the message goes last, after the tool result:

```json
[
  {"role": "assistant", "content": [
    {"type": "thinking", "thinking": "", "signature": "..."},
    {"type": "tool_use", "id": "toolu_01", "name": "run_tests", "input": {"path": "tests/"}}
  ]},
  {"role": "user", "content": [
    {"type": "tool_result", "tool_use_id": "toolu_01", "content": "2 failed, 48 passed"}
  ]},
  {"role": "system", "content": "Read-only mode is on. Do not edit files."}
]
```

The code that runs the tools enforces read-only mode as well, because a system message doesn't guarantee that Claude complies.